**Why one Claude Code conversation can come back in different permission modes**

A saved conversation may reopen in its earlier permission mode one time and in another mode the next, because Claude Code decides the mode from how you resumed. Resuming from the terminal, running non-interactively with `-p`, using the VS Code chat panel, choosing from the session picker at launch, and typing `/resume` in an active session are handled separately.

Opening a background session that hasn't stopped is outside these rules. In that case Claude Code opens the running session itself rather than loading the transcript, and its current permission mode stays as it is.